Rania keeps an activity history for an operations agent built on the TypeScript Agent SDK. She wants each "conversation cleared" entry linked to the user message that caused it and labelled with a time. Her draft guesses the link by picking the nearest message by clock time and sorts the history the same way.

`SDKConversationResetMessage` (`type: "conversation_reset"`), emitted when the conversation is replaced without ending the session, has two optional fields for this. `user_message_uuid` is the `uuid` of the user message that carried the `/clear`, and Rania uses it to match the reset to that message. `timestamp` is when the reset happened, as an ISO 8601 string in UTC. It is for display, not for ordering messages, so she removes the sort. Both fields require Claude Code v2.1.281 or later.

```typescript
import { query } from "@anthropic-ai/claude-agent-sdk";

for await (const message of query({ prompt: "/clear" })) {
  if (message.type === "conversation_reset") {
    console.log(message.user_message_uuid, message.timestamp);
  }
}
```